**Q: Exit tickets are sorted. What does the `k12-lesson-differentiation` math plan say to do with each pile?**

The teacher plan closes with Next Steps, which the skill's math reference in the anthropics/k12-teacher-skills repository lays out as one move for each of three groups:

- **Got it (exit ticket passes):** connect to the forward standard or an upcoming lesson.
- **Almost there:** a targeted small-group or conferring move that addresses a specific gap.
- **Needs re-teaching:** a specific reteach strategy, or a Tier 2/3 flag if the gap is persistent.

The three labels match the example buckets used to sort the exit ticket in the plan's Formative Check, so each sorted result leads to a stated follow-up.